Marta administers Claude Code for an organization that has the Claude Code + Cowork HIPAA configuration. After an update, developers tell her their sessions now open in a different mode, and she wants to know why and how to switch it back.

Claude Code 2.1.326 changed terminal and VS Code sessions in organizations with that configuration to start in auto mode by default. The `disableAutoMode` setting turns it off, so that is the control Marta needs if she doesn't want this default.

The release also changed how auto mode's actions are reviewed for these organizations. On a direct Anthropic API connection, the server-side classifier now checks actions, as it does for other organizations. That statement covers direct Anthropic API connections, so Marta should confirm how her developers connect before assuming it describes their sessions.